**First time using Claude from PHP! One of my tools hands a job to another system and it takes ages. How do I tell Claude "started, not finished yet"?**

Answer the call with a `tool_result` whose status is running. The Claude Messages API calls this async tools. In the PHP SDK, you pass `status: Status::RUNNING` in `ToolResultBlockParam::with(...)`, where `Status` is `Anthropic\Messages\ToolResultBlockParam\Status`. When the job completes, send another result for the same call.

You also have to declare the wait tool in `tools`. Claude calls it when it has nothing else to do or say until a result arrives, and your code answers it. The class is `Anthropic\Messages\WaitTool20261101`. The lines below build that tool and a client with 10 retries, which helps the loop get through a short API overload:

```php
$client = new Client(requestOptions: ['maxRetries' => 10]);
$waitTool = WaitTool20261101::with(maxWaitSeconds: 600);
```